**Roles on the Security posture page in claude.ai**

The Security posture page is an organization-level page in claude.ai. The **Security posture** item under **Organization settings** (https://claude.ai/admin-settings/security-center) leads to it, and the heading on the page reads **Security Center**. Both names refer to the same place.

A member's role decides three things: whether the page is visible to the member, whether the member may attest on it, and whether the member may switch it off and on. No role grants anything unless Security posture is available to the organization. Attesting does not require ownership, because a custom role can grant it to a member who is not an Owner.

Access comes from one of three sources, each with its own set of abilities:

1. **Owner**, **Primary owner**, or a custom role with **Owner access**. These members have all four abilities: seeing the page, attesting, clearing an attestation, and turning the page off and on.
2. **Can manage**, a setting in the **Security posture** row on a custom role's **Admin permissions** tab. It allows seeing, attesting and clearing, and it excludes the off and on switch.
3. **Can view**, the other setting in that row. It allows seeing the page and nothing more.

A member may fit more than one entry. In that case the entry nearest the top of the list applies, so a member who has both **Can view** and **Can manage** is treated as **Can manage**. A member who fits no entry cannot see the page.

The role also has to be held in the right organization. It counts only when the member holds it in the organization whose page is in question, and holding it in the parent organization is not enough.